"This control is not in place, and we accept the risk" is a position that a person can record in an attestation, their statement about a security control (one recommended setting or practice). When the resulting Security posture activity, of type `org_security_control_attestation_updated`, is read from Anthropic's Compliance API Activity Feed, the attestation's value is in the `status` field. For this position the field holds `accepted_risk`, whose readable name is Accepted risk.